**Q: I deleted a memory, yet I can still read its text through the version endpoints. Bug?**

No, that's the intended behavior of Claude Managed Agents memory stores (beta). This Python call removes the live memory:

```python
client.beta.memory_stores.memories.delete(
    mem.id,
    memory_store_id=store.id,
)
```

Its memory versions, the immutable `memver_...` snapshots that each change created, belong to the store and aren't deleted along with it, so the content remains in history. To scrub sensitive content from that history, redact the versions that hold it. Redaction clears the content and preserves the record of who did what and when:

```python
client.beta.memory_stores.memory_versions.redact(
    version_id,
    memory_store_id=store.id,
)
```

The current head version of a live memory can't be redacted. You have to write a new version or delete the memory first.